At a nonprofit, Luis looks after Slack alongside several other jobs. He believes the model Claude uses in the fundraising channel was chosen for the whole workspace, and he wants to note exactly which workspace record is responsible.

The `anthropic_beta_claude_tag_slack_channel` data source, part of the public-beta Anthropic Terraform provider, reads a Slack channel set up for Claude Tag. With `include_inherited` set to `true`, every member of `sources` names the settings level a value comes from. The workspace level is `slack_workspace`. Both `sources.model.slack_workspace` and `sources.reply_mode.slack_workspace` hold a read-only string, `slack_workspace_id`, the workspace's identifier, which starts with `slws_`.

Luis should not reuse that value in the lookup. The `find_one_by` argument also has a `slack_workspace_id`, but it takes Slack's own identifier for the workspace, the kind that starts with `T`. The `slws_` prefix marks the value found under `sources`.